Whether a workspace encrypts its data under an external key config is reported by the Claude API as a small object rather than a plain string. The sample Create External Key response gives `{"type": "attached"}`, and the other possible type is `"unattached"`. That same sample gives the data residency geo as `"us"` and formats its creation and update times like `2024-10-30T23:58:27.427722Z`. Code that parses the response reads these values from `attachment`, `geo`, `created_at` and `updated_at`.